A graduate student in public health has received a long AI-written report and needs to check one statistic before repeating it in a seminar. He wants to know which document it came from.

Claude's Research capability handles this through citations. In its May 1, 2025 announcement of advanced Research, a mode that searches the web, Google Workspace and connected apps before compiling a report, Anthropic said that when Claude incorporates information from sources, it provides clear citations that link directly to the original material. The stated reason is transparency: Anthropic says users can use the findings confidently because they know exactly where each insight originated. To check his statistic, the student follows its citation to the original material and reads it there.